**Flux, Lucene and CloudWatch queries through Grafana**

A Flux query to InfluxDB is placed in `query` and marked with `queryType: "flux"`; otherwise InfluxDB takes `query` for InfluxQL, or `rawQuery`. Lucene text for Elasticsearch also goes in `query`, accompanied by `bucketAggs`, `metrics` and `timeField`. A CloudWatch request is described by six fields: `namespace`, `metricName`, `dimensions`, `statistic`, `region` and `queryMode`. Each set is a per-datasource shape for Grafana's `/api/ds/query` endpoint, recorded in the grafana-api skill reference from Anthropic's claude-tag-plugins repository.